Less than 5% of students in its service regions are reached by conventional educational technology that depends on laptops and reliable high-speed internet, according to one education organization working in Sub-Saharan Africa. Its response was to design for basic smartphones and WhatsApp, technology that families already use daily. Shabnam Aggarwal said this choice "meets families where they are." She spoke as Chief Technology Officer of Rising Academies, which develops the Rori and Tari tools with Claude.